Capture the existing container's ID, add a second container, then capture the newcomer's ID: that sequence puts a newly stored connect token into use on a Docker Compose install of a Claude Enterprise MCP tunnel, because the added tunnel client reads the new token.

```bash
OLD=$(docker compose ps -aq tunnel-client)
docker compose up -d --no-deps --no-recreate --scale tunnel-client=2 tunnel-client
NEW=$(docker compose ps -aq tunnel-client | grep -v "$OLD")
```

Keep every step in one shell, in the deployment directory, and start only if the tunnel is under its tunnel client limit. The option that brings up the extra client is `--scale tunnel-client=2`.